A statistician receives an annotated single-cell object from a colleague and finds new columns in it with no explanation. He needs to know what each one means before he compares cell proportions between groups.

The object came from `transfer_labels`, the scANVI pipeline in the scvi-tools label transfer guide of Anthropic's bio-research plugin. The function writes four things to the query data, the dataset being annotated:

```python
adata_query.obs["predicted_cell_type"] = scanvi_query.predict()
soft = scanvi_query.predict(soft=True)
adata_query.obs["prediction_score"] = soft.max(axis=1)
adata_query.obs["confident_prediction"] = adata_query.obs["prediction_score"] >= confidence_threshold
adata_query.obsm["X_scANVI"] = scanvi_query.get_latent_representation()
```

`predicted_cell_type` is the transferred label. `prediction_score` is the per-cell maximum of the prediction probabilities from `predict(soft=True)`. `confident_prediction` records whether that score meets the confidence threshold, which defaults to 0.5, so he can pick out low-confidence cells. `X_scANVI` is the latent representation of the query cells, used for neighbors and UMAP.